A property-management firm hands a contractor a Claude API key that isn't scoped to a single workspace. The contractor is writing a Ruby tool that answers tenants' questions about bin collection days, and she copies a minimal request that says nothing about workspaces.

Her request needs one more argument. With the Anthropic Ruby SDK, a key that isn't scoped to one workspace must name one, by passing `workspace_id:` with an ID of the form `wrkspc_...`:

```ruby
message = client.messages.create(
  model: :"claude-opus-5-6",
  max_tokens: 16000,
  workspace_id: "wrkspc_...",
  messages: [
    { role: "user", content: "Write a short notice: recycling moves to Thursday." }
  ]
)
```

The argument belongs on each `create` call, so every place in the tool that sends a request has to include it. The requirement applies to keys without a single-workspace scope, which is the kind that she was given.